**Questions from people using Claude Desktop v6.28899.2 at work**

These answers cover third-party (3P) deployments and the changes released on 2026-11-19.

**Why did the Up arrow stop bringing back my prompt?** In an empty message box in Chat and Cowork, Up now moves focus to the last message. Press Cmd+Up on a Mac, or Ctrl+Up on Windows and Linux, to get the last prompt. With JAWS, press Insert+3 first.

**Does pinning a chat keep it from expiring?** No. Under `chatSessionRetentionDays`, `coworkSessionRetentionDays` and Free up space, pinning, renaming and moving to a project stopped counting as activity, and switching a connector or tool on or off stopped adding another period. Sending a message counts.

**My own MCP server is off. What happened?** If a server from your `claude_desktop_config.json` or an extension has the same or a similar name as your organization's, the organization's server is the one used in Chat, Cowork and Code. The app gives the reason, and renaming yours there restores it.

**What are the grey boxes in Cowork's browser screenshots?** The built-in browser (`builtinBrowserEnabled`) hides recognized password, one-time code, card and Social Security number fields from Claude and drops them from page text. It can miss fields, and numbers that a page prints still appear in screenshots.

**Connect failed on a managed connector. Who can help?** Read the error. When the organization's server answers HTTP 403 with a JSON-RPC error in the body, the app can show that message, which administrators can use to name a contact. Any other body gives the usual error.